**I thought effort stopped at High**

*From memory, Claude's effort setting is low, medium or high. Now I see `Effort.Max` in a pull request for our C# project. Is that a typo?*

It's a valid value. The Claude C# SDK offers four effort levels, not three:

- `Effort.Low`
- `Effort.Medium`
- `Effort.High`
- `Effort.Max`

While reviewing, check where the value is assigned. Effort belongs inside `OutputConfig` and is not a top-level request property, so the line should read:

```csharp
OutputConfig = new OutputConfig { Effort = Effort.Max },
```

Any of the other three levels goes in the same spot. Effort can also be combined with `Thinking = new ThinkingConfigAdaptive()`, which turns on adaptive thinking, for control over cost versus quality.